**An MCP server refused by an allow or deny list**

Matching a `deniedMcpServers` entry, or being absent from an `allowedMcpServers` list that has been set, keeps an MCP server out of a TypeScript Agent SDK session. After `setMcpServers()`, such a server is missing from the result's `added` array. Who can fix it depends on where the list lives: the developer can edit a settings file that the app loads via `settingSources`, while a list in managed settings needs a change by administrators. The text shown under `errors` is `Blocked by enterprise policy (allowedMcpServers/deniedMcpServers)`.